Adding an error for a new HTTP status or error code to Anthropic's TypeScript SDK means changing the spec, not writing a class by hand, because those errors are generated from the spec. The generated code chooses the error from the response's status, and also from its code where the spec declares error codes. When a response carries a code this SDK version doesn't recognize, the caller receives the error for the status. The anthropic-sdk-typescript repository sets this out in its contributor guide, `CLAUDE.md`.